# Decision guide: Claude Tag API or claude.ai for Bundle work?

A Claude Tag Bundle groups access, such as connectors, repositories, plugins, credentials and domains, under one name so that Claude can use a team's tools in Slack. The Claude Tag API is a beta limited to Claude Enterprise organizations, and it handles only part of a Bundle's life cycle.

| Task | Where it happens |
|---|---|
| List, get, update, attach or detach Bundles | The Bundle endpoints of the Claude Tag API |
| Create or delete a Bundle | claude.ai, by organization owners and Claude Tag admins |
| Edit the contents of a Bundle that the API can't change | claude.ai |
| Read a credential's secret | No API endpoint returns it |
| Attach or detach an on-call setup's Bundle | Not possible through the API |

For a pipeline that grants teams their tools, the five endpoint operations in the first row are the building blocks. Three limits deserve attention before that pipeline is written.

First, some Bundles accept no changes from the API. An automated job that meets one has to leave the edit to someone working in claude.ai.

Second, secrets can't be read back. The API can change a Bundle's credentials for outside services, but a script that plans to export a secret from one Bundle has no endpoint to call.

Third, on-call setups block attachment changes. Besides the setup's own Bundle, the restriction covers attachments wherever that setup manages the channel or workspace.

A team that wants to follow what its pipeline did can look to the Claude Tag Activity Feed, where a Bundle change records events.